Mei writes a shared Terraform module used by several departments at a university. In testing, the block describing a workspace's data handling has one part filled in and others empty, and she wonders whether something is broken.

That pattern is expected. In the Anthropic Terraform provider (public beta), the `inference_data_privacy` attribute of the `anthropic_beta_workspace` data source contains `human_review`, `safeguards_storage` and `transcripts_storage`. The attribute includes `safeguards_storage`, which says where the data retained by Anthropic's safeguards systems goes, even if the organization doesn't have External Storage enabled. Each of the other nested attributes has a value only if the corresponding feature is enabled.

So Mei's module should not assume `human_review` or `transcripts_storage` has a value. She also needs `efs-2026-10-01` in `betas`, since Terraform reads `inference_data_privacy` only then.